Kwame, an agile coach, is preparing a workshop on bringing AI into a client's whole development process. His collection of tips covers coding well but says nothing on planning or production, and he assumes any guide must be followed from step one to step six.

Claude Academy's AI-native SDLC playbook gives him a fuller structure. SDLC means software development lifecycle, the process that takes software from idea to production. The core of the playbook is its plays, modular units that each describe a change and how to implement it. The plays are grouped into six stages: Plan, Design, Build, Test, Deploy and Maintain. Together these cover the complete lifecycle, which fills the gaps in Kwame's notes. The stages are also non-linear, so he can organize the workshop around all six without presenting them as a fixed sequence.